`ANTHROPIC_API_KEY` wins over two other Claude API authentication methods whenever it is set. The Claude SDK and the `ant` CLI take the key from this environment variable and skip looking for a CLI sign-in (the token stored by `ant auth login`) or for Workload Identity Federation (short-lived tokens for CI, servers, and clusters). One thing ranks higher than the variable: a credential that your code passes to the SDK directly.